**Adaptive thinking despite a request to disable it**

A session in the TypeScript Claude Agent SDK can end up using adaptive thinking even though its options asked for thinking to be off. This was a deliberate change in release 0.3.300, and it applied when the selected model is one that can't turn thinking off. The two settings that were changed to run as adaptive thinking on those models are `maxThinkingTokens: 0` and `thinking: { type: 'disabled' }`.